A boundary between two neighboring `user` messages offers no separation when the Claude Messages API validates the position of a late result. A late result is a `tool_result` sent for an async tool call after the call's earlier running result (`status: "running"`). If message A has an image and message B, directly after it, has the late result, the API sees one message that starts with the image. The reason is that the API merges consecutive `user` messages. The ordering check then fails with the 400 error `` `tool_result` blocks must come before other content ``.